Code that looks right after one attempt may still not work. In Claude Code, the remedy is to hand Claude something it can execute to test the outcome: the project's test suite, a build, or a comparison of screenshots, for example. Claude keeps revising and rerunning until the check comes back passing. This arrangement is called a verification loop.